"Can we just use AI for this?" is a question that often gets asked informally, in a hallway. Replacing that exchange with a quick, calibrated answer taken from the company's use case registry, and spelling out concrete conditions and an obvious next step whenever the answer is conditional, is the declared purpose of use-case-triage. The skill belongs to the ai-governance-legal plugin in Anthropic's claude-for-legal GitHub repository.